**`exited` and `close()` on `SpareProcess`**

`exited` and `close()` are the lifecycle members of `SpareProcess`, the alpha handle for an unbound Claude Code process that `prewarm()` returns in TypeScript Agent SDK v0.3.282 or later. The `exited` promise settles when the process exits, whether or not it was claimed. Replace a spare that exits before you claim it. `close()` terminates the process; called before a claim, it discards the spare and rejects the `claimed` promise.

```typescript
readonly exited: Promise<void>;
close(): void;
```